**Protected-resource metadata for Claude Desktop managed MCP servers**

Protected-resource metadata tells Claude Desktop which resource and which authorization server belong to an MCP server. The app reads it from the `resource_metadata` URL in the `WWW-Authenticate` header, or from `/.well-known/oauth-protected-resource`. Its `resource` value is sent as the OAuth `resource` parameter and must be the server URL or a parent path on the same origin. The operator's authorization server has to come first in the metadata's list. When the MCP server publishes no such metadata, Claude Desktop searches the MCP server's own origin for the authorization server's metadata.